**Getting collected historical balances rather than reconstructed ones in TRES Finance**

Some historical questions call for the exact data that TRES Finance collected, for example audit evidence that must rest on commit-based snapshots, or a trend analysis spanning all commit dates. Asset Balances with Time Capsule does not fit these cases, because that route reconstructs balances at a past date. For such needs the tres-report-advisor catalog in the TRES Finance plugin for Claude Code points to Asset Balances - Archives, which draws on actual commit snapshots. One condition applies: a commit must have been completed at or near the date being examined.